# How to strip a request builder down for Claude Opus 5.6

Much of a Messages API migration to Claude Opus 5.6 consists of deleting code. Each item below can cause a 400 error on that model, whichever model the builder was written for.

1. **Delete sampling parameters.** Remove `temperature`, `top_p` and `top_k` from the request entirely.
2. **Delete the prefill.** A prefill is an assistant turn placed last in `messages` (`Messages` in C# and Go). Claude Opus 5.6 requests must not end that way.
3. **Delete forced tool choice.** The `tool_choice` field (`toolChoice` in Java and PHP, `ToolChoice` in C# and Go) may only have the type `auto` or `none`. Because `auto` is the default, the field can be dropped. Where the old code forced a tool call, write the instruction to call the tool into the prompt.

A builder with no tools can be reduced to this Python call:

```python
client = anthropic.Anthropic()

response = client.messages.create(
    model="claude-opus-5-6",
    max_tokens=4096,
    messages=[{"role": "user", "content": "Draft release notes for this commit log: ..."}],
    output_config={"effort": "medium"},
)
```

The call sends no `thinking`, no `tool_choice` and no sampling parameters, and its last message is a user turn. The `output_config` value sets the effort level, which controls how much Claude Opus 5.6 thinks. Treat `max_tokens=4096` as a low output limit, and revisit it before the call is copied into production code.